`/gaps`, the open gaps tracker skill in Anthropic's regulatory-legal plugin (Regulatory Counsel, from the claude-for-legal repository), begins with a file read. Step one of its instructions tells Claude to read the gap tracker, a YAML file, at this path:

```
~/.claude/plugins/config/claude-for-legal/regulatory-legal/gap-tracker.yaml
```

The steps that follow, which close a gap, record a risk acceptance or report the open gaps, come after this read.